# Prompt injection and the limits of Claude for PowerPoint

A prompt injection is a hidden instruction placed inside content that an AI system reads, intended to trick it into actions the user never asked for. Claude for PowerPoint, the PowerPoint add-in for Pro, Max, Team, and Enterprise plans, reads presentations and attached files, and a file from an external source can contain such instructions. They can manipulate the add-in into extracting data, modifying records, or performing destructive actions. For this reason the add-in should be used only with trusted files.

The carriers are ordinary business materials: downloaded templates, vendor files, collaborative documents, and data imports. The risk has been observed in practice, since testing identified scenarios in which Claude for PowerPoint could be manipulated to extract sensitive information, modify critical data, or act destructively when it was allowed to act without verification.

Verification comes partly through confirmations. When Claude proposes a risky operation, the user is asked to confirm it before it runs. The confirmation depends on the person reading it, so each one deserves careful review, and more so when the file came from an external source.

Human oversight also runs through the add-in's stated limitations. Three uses are not recommended:

- Producing final client deliverables that no person has reviewed.
- Working on presentations that hold highly sensitive or regulated data without proper controls.
- Substituting Claude for the user's own judgment about design and narrative flow.

The first two carry conditions: the concern is the absence of human review in one case and the absence of proper controls in the other.